**Our app shows summaries of web pages, and I'd like a "retrieved on" line plus the link under each one. Does Claude's web fetch tool hand back that metadata, or must I track it myself?**

It's already in the response. On the Claude API's Messages endpoint, a fetch that succeeds produces a `web_fetch_tool_result` block. Inside it, `content` has the type `web_fetch_result` and carries three fields. `retrieved_at` is the timestamp of retrieval, `url` is the address that was fetched, and the nested `content` is a document block holding the fetched material.

```json
{
  "type": "web_fetch_tool_result",
  "tool_use_id": "srvtoolu_01234567890abcdef",
  "content": {
    "type": "web_fetch_result",
    "url": "https://example.com/article",
    "content": {
      "type": "document",
      "source": {
        "type": "text",
        "media_type": "text/plain",
        "data": "Full text content of the article..."
      },
      "title": "Article Title",
      "citations": { "enabled": true }
    },
    "retrieved_at": "2025-08-25T10:30:00Z"
  }
}
```

For your caption, read `url` and `retrieved_at` from the outer `content` object.